Between 200 and 1,000 characters, with 2-4 examples, is the best size for the frontmatter text that tells Claude when to trigger a Claude Code plugin agent. The permitted range is wider, 10-5,000 characters, and whatever the length, triggering conditions and examples have to be present. The text is the agent's `description`, and both ranges come from the validation rules in the plugin-dev toolkit's agent-development skill.